A developer of a customer-survey summarizer uses one terminal for everything. She exports the address and key of her local agent server for the `ant` CLI, brings the containers up again from that terminal, and finds the server calling itself instead of the Claude API.

In the Docker Compose stack of self-hosted Claude Managed Agents, the shell's values of `ANTHROPIC_BASE_URL`, `ANTHROPIC_API_KEY`, and `ANTHROPIC_AUTH_TOKEN` can reach the server through `docker compose` commands. Putting an `env -u` prefix that names all three in front of each such command keeps them away:

```bash
env -u ANTHROPIC_BASE_URL -u ANTHROPIC_API_KEY -u ANTHROPIC_AUTH_TOKEN \
  docker compose up --build -d
```

The prefix is what a coding agent should use when it runs the setup for a person. Working by hand, she can also keep one terminal for `docker compose` and a second for `ant`.